**The `user` variant and `user_id`**

`user` is one of the variants of both `items.scope` and `items.source` in `anthropic_beta_effective_spend_limits`, a data source of the Anthropic Terraform provider. It holds a single attribute, the read-only string `user_id`. The schema describes that string as the "Tagged ID of the member the spend limit applies to." The description is the same in both blocks.

```text
items.scope.user.user_id    (String, read-only)
items.source.user.user_id   (String, read-only)
```